`url_not_in_prior_context` is an error from the `web_fetch` tool in self-hosted Claude Managed Agents. The tool refuses the URL because it retrieves only URLs that come from certain sources. The remedy is for your client to include the URL in a user message. Should the fetch fail even after that, look at whether the page redirects to a different site, and if so, supply the final URL in place of the original one.